**Reviewing a teammate's Python code for Claude message threads. On a refusal it clears `previous_id` and returns early, skipping the history update. Bug or intentional?**

That is intentional. Message threads (beta `message-threads-2026-08-12` on the Messages API) let a request continue from the previous response `id`, but a thread whose last turn ended in a refusal should not be continued.

```python
if reply.stop_reason == "refusal":
    previous_id = None
    return reply
history.extend(new_messages)
history.append({"role": "assistant", "content": reply.content})
previous_id = reply.id
```

Because the return comes first, neither the refused messages nor the refusal enter `history`, your own copy of the conversation. Because `previous_id` is `None`, the next turn has nothing to continue from and sends the full conversation. If threading is still on for that conversation, it goes out as `thread={"type": "create"}`, which starts a new thread.